House style at a crossword subscription app is to abort on anything unexpected, and the team's checker for Anthropic's signed access log follows it. For this format, that policy is too strict in three places.

A verifier of the Access Transparency transparency log, a beta feature of the Compliance API, should pass over the following without failing:

- Additional lines after the root hash of a checkpoint (the log's signed statement) that it does not understand. The signature covers them, so they remain part of the bytes being verified.
- Signature lines whose name is not the verifier's own origin, `axt.anthropic.com/<organization UUID>`, or whose key hash it does not hold.
- Entries of `log_keys`, from `GET /v1/compliance/transparency_log/keys`, whose `algorithm` it does not support. Skip these before parsing `verifier_key`.

If the keys are stored locally, an unknown key hash is also the cue to re-read the keys endpoint.